**Relaying another agent's output from your own code**

Olumide runs a homemade review bot and wants its findings fed into a session driven by the TypeScript Agent SDK. He noticed messages labeled `peer` in his logs and intends to copy that label.

In `SDKMessageOrigin`, the type behind a user-role message's `origin`, `kind: "peer"` marks a message from another Claude Code agent. That can be an in-process teammate or subagent, or a cross-session peer, meaning another of the user's own Claude Code sessions. The desktop app declares this kind when it relays such messages between sessions.

An application's own relay should not use it. To pass along another agent's output, Olumide sends the findings as a separate message with `isSynthetic` set to `true`, `client_composed` set to `true` and `origin` unset. If he set `peer` himself, Claude would read the message as the user's by default.